**When "don't overthink it" changes nothing**

The developer of a trivia game wants quicker, cheaper turns from Claude Sonnet 5.5. He added "keep your reasoning brief" to the system prompt in three different wordings, and the amount of thinking did not dependably drop.

A system prompt request to think less is not a reliable way to reduce thinking on Claude Sonnet 5.5. The control that works is `effort`, the Claude API setting for how much the model thinks. He should lower the level, for example from the default `high` to `medium` or `low`.

One tradeoff matters if he applies the same change to the agent that edits the game's code. At `low` effort, Claude Sonnet 5.5 keeps its thinking short, and in agentic work it can skip verifying a change that it made.